**I'm thinking about taking "AI Fluency for creative work" on Claude Academy, but I like to see the map before I start anything. What parts is it divided into?**

There are seven sections in "AI Fluency for creative work", and they run in this order:

1. Introduction
2. The Creative Lenses
3. The AI Fluency Framework
4. The Inner Loop
5. The Outer Loop
6. Putting it all together
7. Conclusion and badge

The Introduction holds the lesson "Welcome to AI Fluency for creative work". At the other end of this Claude Academy course, "Conclusion and badge" holds the course quiz and the completion badge. The five sections in between contain the remaining lessons.